**Our OAuth authorization server is internal. Can the Owner still add the connector for our tunneled MCP server the usual way in Claude Enterprise?**

Not always. When the authorization server is inside your network, or its source-IP allowlist blocks Anthropic, work out your case first. Two cases replace the standard connector steps:

- **The authorization server has no route on the tunnel:** set up OAuth sign-in through the tunnel.
- **It has a route, but you have not published split metadata:** set the Tunnel OAuth configuration, an option that the standard steps leave off.

The standard steps remain valid when there is both a route and split metadata. In that case, first confirm that `authorization_servers` in the MCP server's `/.well-known/oauth-protected-resource` lists the route's hostname.